**Q: I assumed the structures in the `models/` folder of my Binder Gauntlet output are the structure predictors' refolded complexes. Are they?**

No, they are the design models. Anthropic's Binder Gauntlet guide (the binder-gauntlet skill in anthropics/life-sciences) states that these files are neither later predictions nor experimental structures. The `models/` folder has one PDB or mmCIF file per design. Each file shows the designed complex as it came out of the pipeline, with the binder and the target as separate chains. To see how closely the predictors' refolds matched a design model, look at the `pose_agreement` column in the run's `designs.csv` table, which gives the DockQ between them.